**`/status` names the setting that blocks a gateway**

`/status` in Claude Code names the setting at fault when Claude Code in the terminal can't use the gateway or base URL from the Enterprise Admin Console. In that situation Claude Code doesn't use the organization's connection. One example is a **Helper script** that is missing from the computer. Another is a gateway or Amazon Bedrock proxy whose sign-in flow is `broker` while the admin hasn't allowed browser sign-in.